**New to Cowork here. Some of our vendor files are in Google Drive and some are in Microsoft 365. How does Claude get to them, and who decides what it can see?**

You use connectors, which let Claude work directly with your systems. For a vendor risk review in Claude Cowork, add one connector for each tool you want Claude to use, so in your case you'd connect both Google Drive and Microsoft 365. As for who decides, you do: permissions and access are under your control. Ironclad is a further, optional connector for teams whose executed contracts live there. Alongside any connectors, the review uses a working folder on your computer that you give Claude access to in the Claude desktop app.